A portfolio controller has written an expression to pull a figure and isn't sure that it is valid. He also knows that a partner will ask where the figure came from, so he wants a link back to its origin.

If he works with Lumonic data, the Lumonic plugin in the Claude marketplace has tools for this. Its listing refers to LX expressions, and three of the plugin's tools carry the `lx_` prefix:

```
lx_validate
lx_resolve
lx_traceback_url
```

The listing says the plugin can be used to validate LX expressions and to inspect source context or traceback links, which are the two things the controller needs. The names `lx_validate` and `lx_traceback_url` match those uses, and `lx_resolve` is the third tool in the LX group. Claude's access is limited to the Lumonic workspaces and data available to him as the authenticated user.